**How long a scheduled Cowork task may delete files**

A scheduled Cowork task in Claude Desktop keeps its approval to delete files in one of its folders for 30 days when an administrator has configured nothing. Its other approvals have no time limit in that unconfigured state. To pick a different number of days, or to switch the delete approval off with `0`, set the managed key `mcpScheduledTaskApprovalLifetimeDays`. The key took on this extra role in v5.1231.0, released on 2026-11-10.